To load a backup, a developer at a moving company needs PostgreSQL up and everything else in the quote-estimating agent stack down. His first idea is to stop containers one by one.

A Docker Compose restore of self-hosted Claude Managed Agents does it in two commands, each tied to a directory. After running `unset CMA_SANDBOX_WORKSPACE_KEEP`, he stops the whole stack from the Compose directory where it was last started. After a failed redeploy, that directory is the old one.

```bash
docker compose down
```

Next he goes to the old Compose directory, the one for the release that the backup came from, and starts only the database:

```bash
docker compose up -d --wait postgres
```

He stays in the old directory for the rest of the restore.